**No fan-out from a response that hit its token limit**

Suppose the orchestrator, `claude-opus-5-6`, emits a `Workflow` call listing subtasks and the response stops with `max_tokens`. Anthropic's orchestration mode example (Claude API, Python SDK) launches no subagents, and an unsandboxed `bash` call in the same response is skipped as well. Skipped does not mean unanswered: each call gets its own `tool_result`, flagged as an error and reading "cut off at max_tokens, so not run". The behavior comes from case order in the `match block.name` statement, where a wildcard pattern with a guard is listed ahead of the named tools:

```python
case _ if response.stop_reason == "max_tokens":
```